**What does thinking `type: "between_tools"` do?**

*I found it in a teammate's Claude Sonnet 5.5 config and expected to see a beta header next to it.*

No header is missing. On Claude Sonnet 5.5, `type: "between_tools"` works without any beta. Under that setting, each `thinking` block with text in it is a progress update, a short note that the model writes between tool calls. The response also has no reasoning blocks at all.

Compare that with `display: "updates"`, which gives the same "text means update" rule but needs the `thinking-display-updates-2026-08-18` beta. The `between_tools` behavior described here is specific to Claude Sonnet 5.5. An update block can still come back empty, and your app should display nothing for it.